**Why didn't the feed show our skill's live version changing?**

*I assumed every change to the version our members get would show as a served-version event in Claude's compliance feed. We saved a new version, it went live, and I see no such event.*

That assumption doesn't always hold. The served version is the one members receive, and `GET /v1/compliance/activities` logs changes to it as `claude_skill_served_version_updated`. Three things produce it: an administrator or the owner picks a version, a saved version becomes the served one, or an accepted library submission is published into the skill. When a new version is served the moment it is saved, though, it may show up only as `claude_skill_version_created`. Track both types. For a skill that works as a plugin, look for `claude_plugin_served_version_updated`.